**Q: I've been told a proxy has to relay every single header Claude Code sends or things break. Does that include all the `x-claude-code-*` ones?**

No. An LLM gateway can consume Claude Code's `x-claude-code-*` request headers itself, using them for routing, attribution, and tracing, without forwarding them to the upstream provider. The same goes for the developer's gateway credential, meaning the credential the developer uses to authenticate to your gateway. The headers that do need to pass through unchanged are a different group, including `anthropic-version` and `anthropic-beta`. Watch one case with `Authorization`: when your gateway authenticates to Anthropic with the developer's claude.ai login and not a key of its own, that header must be forwarded unchanged.